An organization's policy sometimes hasn't loaded when a Claude Code session opens. If that happens to a session in the terminal or in VS Code, and no mode has been set for it, Claude Code 2.1.326 no longer begins in Manual mode. The mode it starts in under those two conditions is auto mode.